Half a recipe may already be on the screen when a cooking app's Claude API stream is interrupted. The ingredients are listed, but the later steps never arrived. An interruption like this can leave any consumer of a stream holding incomplete content, and the app should expect it, for example by telling the user that the answer was cut short. The streaming best practice that covers this case is handling partial responses.